**If my mod's `settings.read` hook denies the request, does the Claude Code session end up with no settings at all?**

It doesn't. When Claude Code is the reader and your hook returns `{ deny: reason }`, the session keeps the settings as they were merged before any hook answered, and the debug log records your `reason`. The hook runs on Claude Code's own reads in Claude Code v2.1.304 or later.

A mod that reads settings sees something different. Its `$.settings.read` call rejects with a message in this form:

```
<calling mod>: $.settings.read: <reason>
```

To tell the two readers apart before denying, check `next.origin`, which is `{ plugin: 'engine', tier: 'core' }` for Claude Code and carries the calling mod's name in `plugin` for a mod.